A developer has added sound-looking content to a Claude-powered app three rounds in a row, aiming at the same bucket of eval failures, and the bucket has not budged. Writing round four straight away risks more effort against a grader that is itself mistaken, since a subtly wrong rubric or an outdated canonical answer produces exactly this stubbornness. The right next move in the hill-climb is to re-read the rubric for that bucket first. Should the rubric be changed as a result, everything needs re-grading.